**Zoom Events API: which calls create, read, update and delete an event?**

The Events reference in the partner-built Zoom plugin, from Anthropic's knowledge-work-plugins repository, lists six operations under its Events tag. Listing and creating use the collection path, while reading, updating and deleting use the path with `{eventId}`:

```
GET    /zoom_events/events                          getEvents
POST   /zoom_events/events                          createEvent
GET    /zoom_events/events/{eventId}                getEventInfo
PATCH  /zoom_events/events/{eventId}                updateEvent
DELETE /zoom_events/events/{eventId}                deleteEvent
POST   /zoom_events/events/{eventId}/event_actions  EventActions
```

The name at the end of each line is the operation ID. Updates are sent with PATCH. The sixth operation, `EventActions`, is summarized as "Event actions" and has its own `event_actions` path beneath the event.